`"ephemeral"` is the `type` value of the prompt cache marker in the Anthropic Ruby SDK, and it stays the same in both forms of the marker. The basic form contains `type` alone. The form with a 1-hour TTL (time to live) adds a second key, `ttl`, set to the string `"1h"`. In a system prompt, either hash is the value of `cache_control` on the last block of `system_:`.

```ruby
# Basic marker
{ type: "text", text: long_system_prompt, cache_control: { type: "ephemeral" } }

# 1-hour TTL
{ type: "text", text: long_system_prompt, cache_control: { type: "ephemeral", ttl: "1h" } }
```